`POST /v1/environments` and `GET /v1/environments` are the two operations that share the `/v1/environments` path in the beta Environments API of the Claude platform. The POST form, called Create Environment, makes a new environment from the configuration you specify. The GET form, called List Environments, returns environments and supports pagination.

```
POST /v1/environments
GET  /v1/environments
```